`agent_identity.wag` should be set when self-hosted Claude Managed Agents is rolled back to a release that has workload authorization grants (beta). The operator also replaces each `wag` credential that is missing or changed, following the normal steps for giving an agent access. Those steps include adding the credential to a vault with an `auth` value like this:

```json
{
  "type": "wag",
  "mcp_server_url": "https://mcp.example.com/tickets",
  "scope": "tickets:read"
}
```